**My Zoom integration runs on a server with nobody signing in. I believe the Server-to-Server option uses the admin scopes and skips user consent. Correct?**

Yes, that matches what the Zoom plugin's scopes reference says. The plugin is a partner-built Claude plugin in the anthropics/knowledge-work-plugins repository, and its reference describes Zoom Server-to-Server (S2S) OAuth as intended for backend integrations.

S2S OAuth uses admin-level scopes, meaning permissions whose names carry the `:admin` suffix, such as `meeting:read:admin`. Its access level covers all users in the account. It does not require a user to log in, and the reference marks it as involving no user consent. Admin OAuth uses the same suffix and also reaches all users, so the absence of a login is what the reference singles out for S2S.